A gateway, proxy, or server that validates as an OAuth resource server calls for an access token whose audience (`aud`) is that same endpoint. By default, Claude Desktop on third-party (3P) sends an ID token, whose audience is the value of `clientId`. On Entra ID, where scopes determine the audience, the server's API scope, for example `api://<server-app-id>/.default`, belongs in `scopes`. The switch between the two tokens is `bearerTokenType` in `inferenceIdpOidc` (since version 2.7032.0), changed from `id_token` to `access_token`.